**Questions from a team running Claude on Microsoft Foundry (hosted on Azure)**

*We retry refused requests on a second model. Can we avoid paying to cache the conversation twice?*
Fallback credit exists for that. A refusal returns a token, and a retry that sends it as `fallback_credit_token` pays the read price for the part that the first model read from its cache. On Microsoft Foundry (hosted on Azure) the feature is in beta on the Messages API. It isn't available with Managed Agents.

*Which models does it cover here?*
Four: Claude Opus 5.5, Claude Opus 5, Claude Sonnet 5.6 and Claude Sonnet 5.5.

*What about Claude Opus 5.6, or the Fable and Mythos models?*
The Azure-hosted list for fallback credit omits them all. Microsoft Foundry (hosted on Anthropic) is a separate offering, and its beta list does include Claude Opus 5.6, Claude Fable 5.2, 5.1 and 5, and Claude Mythos 5.2 and 5.1.

*Why does the request need a special header?*
Experimental features and new model capabilities are reached through beta headers until they join the standard API. Fallback credit is still at that stage, so the beta is sent on the first request and again on the retry.

*Which header value should we send?*
Microsoft Foundry accepts any one of `fallback-credit-2026-07-01`, `server-side-fallback-2026-07-01`, `fallback-credit-2026-06-01` or `server-side-fallback-2026-06-01`. The Claude API, Claude Platform on AWS and Claude Models on Google Cloud (Anthropic managed) offer the same four choices.

*How do we confirm that it worked?*
Read `usage.fallback_credit` on the retry. A status of `redeemed` means the credited tokens moved from `cache_creation_input_tokens` to `cache_read_input_tokens`.